Trail cameras in a nature reserve capture hundreds of frames overnight, and a conservation app summarizes which animals passed by. The developer tried the idea on claude.ai, hit a ceiling at 20 pictures, and hard-coded batches of 20.

That ceiling is the claude.ai maximum of 20 images per message. The Claude API allows more: 100 images per request for models with a 200k-token context window, and 600 per request for all other models. The batch size should therefore follow the context window of the chosen model.

Image count is not the only cap. A request may hit its size limit first, which is 128 MB on the first-party Claude API, while other platforms set their own limits. A request with more than 20 images also falls under a stricter per-image dimension limit, which resizing both sides to 3,000 px or less avoids.